The use-case-triage skill in Anthropic's ai-governance-legal plugin (claude-for-legal repository) gives citations that do not come from model knowledge their own source tags. `[registry]` marks material drawn from the practice profile's use case registry. `[Westlaw]`, `[EUR-Lex]`, `[regulator site]` or the MCP tool name marks a citation retrieved from a connected legal research tool. `[web search — verify]` is for web-search citations, and `[user provided]` is for citations supplied by the user.